**Decision guide: does this question belong with the CoCounsel Legal plugin for Claude?**

The CoCounsel Legal plugin runs Westlaw Deep Research in Claude for CoCounsel Legal subscribers. Four checks help to sort a question before it is sent.

**1. Is it a question about what the law is and how it has been applied?** If so, the plugin fits. Suitable questions ask how courts have ruled on an issue, what authority supports or challenges a position, what the elements or defenses of a claim are, or what standard governs an issue in a particular jurisdiction. Questions about how a statute, regulation or doctrine is being interpreted and applied also fit, as do requests for both sides' arguments on an unsettled question.

**2. Is it a request for one document, or for a summary of one?** The plugin is not meant for retrieving a specific document's full text. Nor is it meant for summarizing what a given statute, regulation or treatise says on its own, as in "what does the California Evidence Code say about hearsay?"

**3. Does the answer depend on a client's facts?** Identifying causes of action that a client could bring and applying law to a specific fact pattern are both out of scope. The skill researches legal questions in the abstract, not whether a set of facts states a claim or how the law would resolve those facts.

**4. Does it ask for a statistic, a calculation, a forecast or a profile?** Analytics requests, calculations such as the last possible filing date, outcome predictions, and information about specific judges, attorneys or parties are all excluded uses.